**Ending stream loops after an unrecoverable error**

When a Claude Managed Agents session (beta header `managed-agents-2026-04-01`) hits an unrecoverable error, a reader that watches only for idle events can leave its stream open. Every stream loop therefore needs a second exit condition for termination, and the event name depends on which stream is being read. Code consuming the session-level stream should break on `session.status_terminated`. A watcher attached to one child agent's thread stream should break on `session.thread_status_terminated`. A multiagent client that runs both kinds of loop needs both checks.